The security center is a page in Organization settings for Claude Enterprise. It compares an organization's Claude settings with Anthropic's recommended configuration across chats, Claude Cowork, and Claude Code, which lets security and IT teams review those settings in one place. Its intended users are the people who own the organization's Claude configuration: Claude Owners, along with the IT and security teams who review how Claude is set up.